**Which package to install before calling Claude through a Google Cloud project**

A Python developer who wants to reach Claude through their own Google Cloud project, on the service that Anthropic operates, installs the Anthropic SDK with an extra added in brackets. The service is Claude Models on Google Cloud (Anthropic managed), it calls for Python 3.10 or later, and the extra is named `google_cloud`:

```bash
pip install -U "anthropic[google_cloud]"
```

This step comes before writing the first request with the `AnthropicGoogleCloud` client.